Examples for all features within comprehensive documentation, a published policy for updating dependencies, and a public roadmap of concrete steps and work items tracking the required specification components: a Model Context Protocol (MCP) SDK has to offer all of these to reach the top tier. It also has to ship a stable release that follows idiomatic versioning patterns and documents its breaking-change policy, a combination called clear versioning. The tier that demands this set is Tier 1 (Fully Supported).